**How the Linear plugin's listing describes Linear**

The Linear plugin's page in the Claude plugin marketplace characterizes Linear, the service the plugin connects to Claude Code, as a modern issue tracker. The same listing calls Linear's interface fast and streamlined and says it was designed for product teams. These descriptions are the listing's own wording, given alongside its statement that the plugin integrates with that interface.